A tool call in the Claude API delivers Claude's intent as a `tool_use` block containing a tool name and a JSON object of arguments. It is the right carrier for a decision that code must act on. One clear sign that a tool call is missing is a regex written to extract a decision from the model's output. Parsing free-form text to recover structured intent shows that the structure belongs in the tool's schema.